**Q: Exact names, please: which Deel plugin tools in Claude cover org info, people fields and worker access?**

Deel's listing in the Claude marketplace includes three tools in that group:

- `get_current_organization`, named for retrieving the current organization
- `get_custom_field_from_people_by_id`, named for retrieving a custom field from people data by ID
- `create_worker_access_token`, named for creating an access token for a worker

Two of them are `get_` lookups and one is a `create_` action. They sit in the same tool list as the plugin's contract, payment, time-off and calculation tools, and the Deel plugin as a whole connects Claude to your Deel account.